**Quick demo on my everyday Chrome profile before I add the safety stuff. Fine?**

Use a throwaway browser for that demo. With the SDK browser toolset (beta, Python and TypeScript), what Claude does next depends on the pages it reads. A hostile page, or text injected into an ordinary one, can try to reach internal services, pull files from the host, or trigger actions that have real effects.

Any other browser should wait until all six steps are done: write a URL policy for `navigate`, intercept requests in your driver, put egress policy on the container, confine uploads and downloads (or leave uploads off), gate consequential members with `confirm`, and isolate the browser host in a dedicated container or VM for each session.